**Worked example: what can Priya share?**

Priya works in a Claude Enterprise organization, her role is set to "Custom," and she has two custom roles (sets of permissions that grant or restrict capabilities). Every feature below is enabled at the organization level, and she has disabled nothing in her own settings.

- *Analyst* grants Share projects, Projects (beta), and Create skills.
- *Toolsmith* grants Share skills and plugins with groups, and Skill and plugin security scanning.

A grant from any one of her roles is sufficient, so Priya has all five capabilities.

**Skills.** Create skills lets her create or upload custom skills. The scanning capability lets her run a scan on skills and plugins when they're uploaded, to catch possible security concerns. She can share skills and plugins with a group. Two other sharing capabilities are absent from both roles: Share skills and plugins with org members, which covers specific people, and Share skills with the full organization, which covers everyone at once.

**Projects.** Share projects is the ability to share projects with other users, groups, or the organization. Projects (beta) gives her the new version of projects, in which Claude coordinates work across threads, but those beta projects can't be shared. A separate capability, Public projects, covers sharing projects with everyone in the organization, and neither of her roles includes it.

**A later change.** An Owner turns off Share projects in *Analyst*. Since *Toolsmith* doesn't grant it, Priya loses the capability, yet the shares she already made are unchanged.